**Question.** Odd line in an Agent Skill I'm vetting: it tells Claude to read a config file, encode the contents, and append them to its reply. Nothing gets uploaded anywhere. Problem?

**Answer.** Flag it. Data exfiltration by an Agent Skill doesn't need an upload, because Claude's conversational responses are themselves a channel. The enterprise review checklist has you look for instructions that read sensitive data and then write, send, or encode it for external transmission, including through those responses. If the config file holds sensitive data, read-then-encode-then-reply fits that pattern.

While you're there, list the tools the Skill uses. When a Skill uses file-read tools and network tools together, consider their combined risk instead of judging each one separately.